After putting a short question in front of staff inside Claude, the enablement manager at an insurance broker, an Owner on a Claude Enterprise plan, has a slide deck due Friday. He wants to know how many people answered, whether the answers varied from one team to another, and how to get the numbers into a spreadsheet.

The results at Analytics > Surveys, available in Claude's Analytics settings for Team and Enterprise organizations, supply all three. Surveys are short in-product questions shown as a small card in Cowork or chat, and their results include response rates, a breakdown by surface and by group, and a CSV export for each survey. He reads the response rate, compares the surface and group breakdowns, and downloads that survey's CSV file to build his charts.